**Thinking blocks across Claude Fable 5.1 and Claude Fable 5.2**

Thinking blocks carry a model's reasoning through a Messages API conversation, and between these two versions they are readable in a single direction:

| Blocks produced by | Sent to | Readable |
|---|---|---|
| Claude Fable 5.1 | Claude Fable 5.2 | Yes |
| Claude Fable 5.2 | Claude Fable 5.1 | No |

A conversation upgraded from `claude-fable-5-1` to `claude-fable-5-2` therefore holds on to the reasoning done so far. Going the other way, the older model can't use what the newer one wrote.